**Activity log shows no record of the Stop our user pressed**

*A user hit Stop while their Claude Managed Agents session had every thread paused at its budget cap. The request succeeded, but listing the events shows no `user.interrupt`. Did we lose it?*

Nothing was lost, because it was never stored. With all threads paused at the cap, the platform accepts `user.interrupt` and then ignores it: the event isn't persisted, doesn't appear in the event list, and changes no state. Open dynamic workflow runs aren't ended by it either, since the budget has already paused them. If your activity log should show that click, record it in your own application. The session stays paused until its budget is set above the consumed list cost or removed.